A cost floor is what a team can estimate before scaling an AI-driven code modernization. The figure comes from recording the tokens used while modernizing a small part of the codebase and extrapolating across the remainder. It is a floor because costs that the small run could not observe, reconciliation on a live codebase being one example, stay classed as unknowns. Anthropic's forward deployed engineers recommend this pilot-based method in their September 2026 code modernization guide.